Reviewing a colleague's pull request at a language-tutoring marketplace, a developer spots a loop that builds each Slack update from a fixed list of setting names and fills every gap in the repository file with `None`. One entry on that list controls how Claude takes part in a channel.

That entry is the reply mode, and Claude Tag doesn't allow clearing it. Through the Claude Tag API (beta, available to Claude Enterprise organizations only), a request that clears a stored reply mode returns `400`. The failure also takes the rest of the request with it, because the API stores none of the settings when it rejects one.

The loop needs a special case. If the configuration declares a reply mode for the channel, send it when it differs from the stored one. If the configuration declares none, leave the reply mode out of the request, and the channel keeps its value.